Four goals motivate modeling the RNA and surface protein measurements of a CITE-seq experiment together. One is integration across batches, and another is denoising of the protein signal. The remaining two are a latent representation learned jointly from both modalities and cross-modal imputation. The scvi-tools skill in Anthropic's Bio-Research plugin lists all four as aims of a single joint model, which is named totalVI.